**Can I call any Zoom Apps SDK API once the SDK is loaded?**

Only when the API is supported where the app is running. The Zoom Apps SDK 5-Minute Preflight Runbook, shipped with the partner-built Zoom plugin in the anthropics/knowledge-work-plugins repository, says to call APIs only when they are supported in the current context and capability set. Context here means the running context, such as `inMeeting`, `inMainClient` or `inWebinar`.

To find out what is supported, the runbook says to inspect the SDK's initialization and capability negotiation results. In its example code, the object returned by `zoomSdk.config()` carries `runningContext` and `supportedApis`, and the app looks at those values before relying on a given API.